After marking a long style guide for reuse, the developer of a newsroom headline generator tries to tell whether it worked by timing each Claude call with a stopwatch in her C# code. The timings jump around and prove nothing either way.

The Claude API reports prompt caching activity in the response, so she can read it directly. In the C# SDK, cache hits are verified through two properties on `response.Usage`. `CacheCreationInputTokens` counts input tokens that went into creating the cache, and `CacheReadInputTokens` counts input tokens read from it.

```csharp
Console.WriteLine($"created: {response.Usage.CacheCreationInputTokens}");
Console.WriteLine($"read: {response.Usage.CacheReadInputTokens}");
```

She prints both numbers for consecutive requests that share the style guide. Tokens showing up in `response.Usage.CacheReadInputTokens` on a later request confirm a hit.